A florist's ordering assistant has tightly controlled tool settings: exact schema enforcement, one call at a time, and a forced first lookup. Before Mother's Day, the developer wants Claude to check dozens of suppliers from a single script.

Programmatic tool calling fits the goal, because Claude's code calls the supplier tool from a code execution container without a model round trip per call. It needs `code_execution_20260120` or later and a supported model such as `claude-opus-5-6`. All three existing settings clash with it, however:

- Tools marked `strict: true` (structured outputs) aren't supported with programmatic calling.
- `disable_parallel_tool_use: true` isn't supported either.
- `tool_choice` can't force a specific tool to be called programmatically.

The migration therefore means removing `strict: true` from the supplier tool, dropping the parallel-use flag, and taking the tool out of `tool_choice`. Naming a tool there without `"direct"` in its `allowed_callers` returns an HTTP 400.